**After a Helm install, what executes the agent's `bash` calls?**

*I just deployed self-hosted Claude Managed Agents on Kubernetes. I never started a worker, so is there a step left before agents can use tools?*

The Helm charts have covered it. They create an environment named `default` and run its workers, the processes that carry out built-in tools such as `bash`. The quickstart stack does the same, with an environment named `compose-sandbox`.

To start a session, look up the environment's ID from a terminal where `ANTHROPIC_BASE_URL` and `ANTHROPIC_API_KEY` point at your server:

```bash
ant beta:environments list
```

Running workers of your own is optional. If the ones that came with the deployment are all you need, you can skip creating a separate environment and environment key with `cma-server-admin bootstrap`.